A freelance illustrator keeps her commissions on boards and cards, and she spends half her morning flipping between her chat window with Claude and the browser tab where those cards live. She wants to handle her task list from the conversation itself.

The Claude marketplace lists Trello at claude.com/marketplace/plugins/trello under the tagline "Get things done in Trello". According to that listing, the Trello MCP server lets Claude interact with a user's Trello boards, cards and tasks using natural language. The MCP server is the piece that connects Claude to Trello. She adds it with the listing's "Add to Claude" link. Once it is configured, the listing says, she can manage her to-dos without having to switch between tabs, by writing ordinary requests to Claude about her boards and cards.